**Q: We finished setting up the commercial-legal plugin a while ago, and I'm nervous. If someone runs the cold-start interview again, does it silently wipe our profile?**

It isn't written to. When the practice profile is already populated and `--redo` was not passed, the cold-start-interview skill in anthropics/claude-for-legal tells Claude to ask first, with a warning about the overwrite: "Looks like you're already set up. Want to re-run the interview? This will overwrite `~/.claude/plugins/config/claude-for-legal/commercial-legal/CLAUDE.md` (I'll show you a diff first)." A deliberate re-run looks like this:

```
/commercial-legal:cold-start-interview --redo
```

That run interviews you again and shows a diff before overwriting the file.